**Two paths to proving copying**

The copyright mode of the infringement-triage skill, in the ip-legal plugin of anthropics/claude-for-legal, sets out two paths for proving that a defendant copied a work. The first is access plus probative similarity: the defendant had access to the work, and the two works share features probative of copying. The second is striking similarity: even absent proof of access, the similarity is so striking that independent creation is unlikely.